Telling a well-supported pattern from a guess requires knowing how often it occurred and where. A provenance tag such as *(seen 3×: INC-101, INC-118, INC-131)* supplies the count and the incidents, while one such as *(seen 1×, unverified: INC-129)* marks the row as only a hypothesis. Those fictional tags end rows laid out under If you see, And, It usually means, and Then, which together form the correlation table of the test-failures reference in Anthropic's On-Call Kit.